**Finding a credential field under your SDK's spelling**

A self-hosted Claude Managed Agents server enforces rules on three parts of an environment variable credential: its network type, its host list, and where the secret is injected. How those fields are written depends on the Claude SDK language. A Java or PHP developer sets the host list with `allowedHosts` and the injection target with `injectionLocation`. Someone working in Go or C# uses capitalized forms: `Networking`, `AllowedHosts`, and `InjectionLocation`. The base names behind these spellings are `networking`, `allowed_hosts`, and `injection_location`.